How many edits did it take to point existing OpenAI chat completions code at a Claude model for a test? From February 27, 2025, the answer was three: a new model name, a new base URL and a new API key. Support extended to core chat completions functionality. Anthropic made this possible with the OpenAI-compatible API endpoint it launched for the Claude API that day.